# Troubleshooting: HTTP 403 on session and vault sub-resources

**Applies to:** Claude Models on Google Cloud (Anthropic managed), where Google Cloud IAM answers with HTTP 403 when the caller lacks a route's `claude.googleapis.com` permission.

**Symptom:** You matched a permission to the HTTP verb of a call on something nested inside a session or vault, and the permission turns out to be the wrong one.

**Removing a session resource.** `DELETE /v1/sessions/{session_id}/resources/{resource_id}` is checked against `sessions.update`. The `sessions.delete` permission applies only to deleting the session itself. Adding or changing a resource, sending events with `POST /v1/sessions/{session_id}/events`, and updating the session with `POST /v1/sessions/{session_id}` also use `sessions.update`.

**Archiving a thread.** The route `POST /v1/sessions/{session_id}/threads/{thread_id}/archive` shares `sessions.archive` with `POST /v1/sessions/{session_id}/archive`.

**Managing a vault credential.** Neither `vaults.create` nor `vaults.delete` applies to credentials. To add, modify or delete one, the caller needs `vaults.update`. Archiving one takes `vaults.archive`, and reading one takes `vaults.get`.

**Validating an MCP OAuth credential.** This check of a stored credential has a dedicated permission, `vaults.verify`:

```
POST /v1/vaults/{vault_id}/credentials/{credential_id}/mcp_oauth_validate
```

**Fix:** Look at the role granted on the Google Cloud project. `roles/claude.viewer` holds only the `get` and `list` permissions, so of the vault operations above it can only read a credential. `sessions.update`, `sessions.archive`, `vaults.update`, `vaults.archive` and `vaults.verify` all come with `roles/claude.user` and `roles/claude.admin`.